When Claude takes too long to write a bedtime story, a children's audiobook app should play a prerecorded tale. Today a bare `except` does that for every failure, hiding real bugs. The developer needs to single out the too-slow case.

The Anthropic Python SDK raises `anthropic.APITimeoutError` when a request times out. It also retries timeouts according to `max_retries`, which defaults to 2, so both that value and `timeout` affect how long a listener waits.

```python
import anthropic

client = anthropic.Anthropic(timeout=20.0, max_retries=1)

try:
    story = client.messages.create(
        model="claude-opus-5-6",
        max_tokens=1024,
        messages=[{"role": "user", "content": "Tell a short bedtime story."}],
    )
except anthropic.APITimeoutError:
    story = None  # play the prerecorded tale
```

Setting `max_retries=0` turns the automatic retries off.